Someone without a Paxton account who wants to research U.S. law in Claude begins by signing up at https://app.paxton.ai/sign-up. Connecting comes later, once the new account has legal research access. An administrator of the user's Claude workspace may also need to enable the connector. Paxton lists these steps for newcomers to Paxton Legal Research, its offering in the Claude marketplace.